A freelance engineer returns to a half-finished language port on Monday and needs to know which files are actually complete. She would rather not rely on what a long chat claims was finished. The Claude Code Migration Kit from Anthropic settles the question with a standing rule in its `CLAUDE.md`: queues live on disk.

A unit of work is done when its output file exists at the path the naming rules dictate. It is never done merely because an orchestrator, the agent coordinating the work, remembers it. So she checks the expected output paths, which follow the naming rules in the migration rulebook. The same rule tells Claude that if it finds itself tracking state in conversation, it should stop and write a manifest instead, and it points to `scripts/queue_runner.mjs`. Because state is on disk, the kit describes resuming a phase as free.